Complaints about a film-production scheduling assistant on Claude Sonnet 5.5 share a pattern: it loses the thread on marathon days, after someone hooks up the weather plugin, or the morning after. The developer's random sample of recordings shows none of it.

Preserved thinking invalidates a `thinking` block when the `system` prompt, `tools` or messages before it change, so the sample must include the moments when apps rewrite those. Where the product has them, the captures include:

1. A conversation long enough to trigger compaction or truncation, which rewrites earlier turns when the client does it.
2. One that connects a plugin or tool mid-session, growing the tool list.
3. One resumed from storage or after a restart.

These sit among the ten to thirty normal conversations captured. The Claude API's own threshold compaction and context editing never count as edits.